**I'm new to this. Does the Terminal49 plugin for Claude have anything apart from the tools about individual containers?**

Six of its 13 tools fall outside the container group. Two carry "shipment" in their names, `get_shipment_details` and `list_shipments`. The other four are `list_tracking_requests`, `get_supported_shipping_lines`, `list_parties` and `search_docs`. Several of these names line up with what the Claude marketplace listing says Terminal49 is for: it describes the plugin as helping users find and monitor ocean shipments, check supported shipping lines and create new tracking requests, alongside its work with containers, routes and transport events.